**A non-null `attestation` is not always a counting one**

`attestation` can hold an object in the Claude Compliance API Security posture response even though that attestation is no longer in effect. The control's `status` and `rating` are then the ones it would have if nobody had attested, and `state` holds a value other than `in_force` or `null`. This applies only to kinds the response normally shows. Kinds it normally omits, such as Failed on any control or Completed on an automatic one, remain `null` when out of effect.